**Comparing scopes for a SPIFFE federation rule**

An Anthropic federation rule maps JWT-SVIDs, the signed tokens that SPIFFE workloads present, to a service account for the Claude API. Its `match` block determines how many workloads get in, and the goal is the narrowest scope that still fits the use case.

| `subject_prefix` | Admits | Use it when |
|---|---|---|
| `spiffe://prod.example.com/ns/inference/sa/worker` | One workload | A single service needs access; note the absence of a trailing `*` |
| `spiffe://prod.example.com/ns/inference/*` | All workloads registered under the `inference` namespace | Every one of them should map to the same Anthropic service account |
| `spiffe://prod.example.com/*` | The entire trust domain | Avoid it when a narrower prefix fits |

The last row becomes more dangerous if `audience` is missing too. Such a rule takes JWT-SVIDs issued for any audience at all, even those a workload obtained for an unrelated relying party.

Growth happens along two axes, and neither calls for moving down the table.

*More namespaces.* Suppose a `search` namespace needs the Claude API alongside `inference`. Stretching the existing prefix to the trust-domain wildcard would cover both, and everything else as well. Add a second rule for `spiffe://prod.example.com/ns/search/*` and target it at a new Anthropic service account, so each namespace has a rule and an account to itself.

*More trust domains.* A federation issuer tells Anthropic where a token's signing keys come from. Since each SPIRE trust domain signs with different keys and runs its own OIDC Discovery Provider, each one is registered as a distinct issuer. A rule's `issuer_id` then has to name the issuer that owns the SPIFFE IDs in its `subject_prefix`.